A graduate student in cell biology is preparing a lab meeting talk and needs a figure of a signaling pathway. She already uses Claude for her research work and wonders whether there is a plugin for it that deals with scientific figures.

The Claude Marketplace on claude.com lists a plugin named BioRender that matches her need. Its description reads: "BioRender MCP server for creating and accessing scientific illustrations". That wording covers two tasks, making illustrations and accessing them, and it identifies the plugin as an MCP server, meaning a server for the Model Context Protocol.

To find it, she goes to https://claude.com/marketplace/plugins/biorender. The BioRender listing there has an "Add to Claude" link, which opens in a new tab.